**`api_key_requester_unconfirmed` and `sandbox_egress_restricted`**

`api_key_requester_unconfirmed` and `sandbox_egress_restricted` are the two specific error codes listed for the Claude API's beta Archive Service Account endpoint. Each one comes with HTTP status 403. The code is found in the response body as the value of `error.details.error_code`. These two are in addition to the general HTTP errors, which any Claude API method can also return.